**Q: A delegate in anthropics/commerce-agents sees the chat history and can use the main agent's executor, right? I was planning to have one apply a price change.**

No on both counts. A `DelegateExtension`, the one form a second model call takes in Anthropic's anthropics/commerce-agents, receives a brief and the handles in `DelegationContext`. It never receives the conversation or the executor, which is the component that runs the agent's tool calls.

Its output is equally narrow: it returns one result, validated against `result_model`. Three actions are closed to it. A delegate cannot write, cannot present, and cannot call another delegate. Applying a price change is a write, so a delegate can't do it for you.